`No project was given` is an error Claude Code can show when it is configured for Claude Models on Google Cloud (Anthropic managed). The fix is to set `ANTHROPIC_GOOGLE_CLOUD_PROJECT` to your Google Cloud project ID and then restart Claude Code. One place to set it is the `env` block of the user settings file, `~/.claude/settings.json`, replacing `my-project-id` with your own ID:

```json
{
  "env": {
    "ANTHROPIC_GOOGLE_CLOUD_PROJECT": "my-project-id"
  }
}
```